A café manager suspects that a supplier expense was typed into Zoho Books twice. Step 4 of the month-end-prep skill, in Anthropic's Small Business plugin, looks for this with the same rule it uses for Xero: a document keyed twice is two documents. Invoices and expenses are scanned separately. A pair is flagged when it has the same `customer_name` (invoices) or `vendor_name` (expenses), the same `total` within 0.01 in the base currency, dates within 5 calendar days of each other, and either both unpaid or one paid inside the window. The usual false positives are recurring expenses, where `recurring_expense_id` is set, and invoices created from a recurring invoice, where `recurring_invoice_id` is set. Claude shows that id so the manager can see why the pair matched.